A Claude Code user who wants somewhere private to write things down during a session can get that from a plugin on the Claude marketplace. The command that gives access to the notepad is this one:

```
/notes
```

The notepad is provided per session, so every Claude Code session has one. The plugin that supplies both the notepad and the command is called Session Notes.